**`pyright-lsp`, `gopls-lsp` and `rust-analyzer-lsp`**

These three Claude Code code intelligence plugins each connect Claude Code to a language server binary that you install separately:

- `pyright-lsp` serves Python and needs `pyright-langserver`, which comes from the `pyright` package.
- `gopls-lsp` serves Go and needs `gopls`, installed with `go install`.
- `rust-analyzer-lsp` serves Rust and needs `rust-analyzer`, a rustup component.

All three give Claude diagnostics and code navigation in terminal sessions.